**IG Group's Claude for Work Deployment, Stage by Stage**

These stages are drawn from Anthropic's customer case study of IG Group, an online trading and financial services company.

**Evaluation.** Olga Pirog's Data and AI transformation team at IG Group ran an experimentation program that weighed generative AI use cases and technology partners. Of the AI providers tested, Claude consistently came out ahead, the case study says. The team singled out its reasoning capabilities and ease of use, and Pirog said, "Claude could solve problems that other models could not."

**Phased rollout, December to April.** The implementation plan proceeded in phases over these months. It included tiered training programs and specific adoption targets, with a goal of at least 60% adoption across the organization.

**Support during implementation.** Pirog said that what differentiated Anthropic was "their commitment to coming on the journey with us," and that Anthropic's teams even navigated difficult conversations with stakeholders and complex approval processes.

**A shift toward managers.** When IG Group analyzed its adoption patterns, it found significantly higher team-wide adoption where managers actively used Claude than where teams depended solely on individual champions. The company responded by training and engaging managers first, and adoption across departments accelerated.

**Return on investment (ROI).** Pirog said IG Group reached full ROI within the first three months. She credited productivity improvements, speed-to-market gains and lower agency costs, and she said productivity rose by 100% in some use cases.

**The continuing partnership.** The case study says the partnership with Anthropic remains foundational to IG Group's success. Pirog stated that "Anthropic is the only generative AI company that delivered on time, all the time."